Two co-founders of a translation-workflow product disagree about where to run their agent. One prefers AWS, the other Google Cloud, and both need the agent to wait for a human before it publishes a finished translation. Each worries that the other's choice would limit which models can do that.

The feature they need is permission policies in Claude Managed Agents, which decide whether a tool call runs, waits for approval or is denied. Its status is identical on the Claude API, Claude Platform on AWS and Claude Models on Google Cloud (Anthropic managed): beta, for all models. The required beta header is `managed-agents-2026-04-01`. An `always_ask` policy on the publishing tool makes each call wait for approval.

Amazon Bedrock is a separate listing from Claude Platform on AWS. It also has the beta for all models, but with its own policy defaults.